Priyanka is reviewing a colleague's pull request for a tool that relabels access groups in their Claude Enterprise organization. The request includes a header with a date in it, and she wants to know what it is and whether the call needs it.

The tool uses the Claude API's Update RBAC Group endpoint, `POST /v1/organizations/rbac_groups/{rbac_group_id}`, which changes a group's name. That endpoint accepts `anthropic-version` as an optional string header. The reference example sends it with a date as the value:

```
anthropic-version: 2026-10-21
```

Since the header is optional for this endpoint, Priyanka need not treat it as mandatory, and keeping it with the value `2026-10-21` matches the example request. That example also sends `Content-Type: application/json` and `Authorization: Bearer $ANTHROPIC_API_KEY`. The endpoint is for Claude Enterprise organizations only and cannot modify groups with source type `"scim"`, which come from an identity provider.